**Go developer here. I want a counter of advisor consultations per Claude Managed Agents session. Which field do I key on?**

Match the reserved name `anthropic.advisor`. In Managed Agents (beta), each consultation with the advisor model runs in its own thread, and the name shows up in two places on the event stream:

- Thread lifecycle events such as `session.thread_created` carry it in `agent_name`, which is `AgentName` in Go and C#, and `agentName` in Java and PHP.
- The `agent.thread_message_received` event that delivers the advice carries it in `from_agent_name`, which is `FromAgentName` in Go and C#, and `fromAgentName` in Java and PHP.

Counting `agent.tool_use` events would give you zero, because a consultation emits none.